**My deck is done but the quarter just closed and the figures are stale. I take it Pitch Agent has something for updating an existing presentation?**

That's correct. The Pitch Agent plugin for Claude includes deck-refresh, a component that updates a presentation with new numbers. Its listing names four kinds of update: quarterly refreshes, earnings updates, comp rolls and rebased market data. A newly closed quarter fits the first of these. The listing also gives sample requests that deck-refresh is meant to handle, including "update the deck with Q4 numbers" and "refresh the comps", where comps means the comparable company figures.